A hospital supply company runs Windows everywhere and signs staff in with Microsoft Entra ID. Desktop administrator Malik wants its inventory MCP server to be ready in Claude Desktop on 3P without anyone pressing Connect.

The setting for that is `oauth.autoConnect` in the server's `managedMcpServers` entry, and it has a Windows-specific rule. For Entra ID, `oauth.authFlow` is set to `broker`, so sign-in runs through the OS identity broker instead of the system browser. Any other identity provider must accept the Windows sign-in.

```json
"oauth": {
  "mode": "byo",
  "clientId": "<client-id>",
  "tenantId": "<tenant-id>",
  "scope": "api://<app-id>/<scope>",
  "authFlow": "broker",
  "autoConnect": true
}
```

With `broker`, the scope does not need `openid`. The broker does need Entra-registered devices, the broker redirect URIs in the app registration, and a commercial or GCC tenant. If sign-in would require a prompt, people still press Connect.